**Code review notes: hand-written verifier for Sign in with Claude ID tokens**

The change under review verifies ID tokens from Sign in with Claude (beta) without a library that picks the key. Its logic, in pseudocode:

```text
1  keys = keys fetched once at startup from jwks_uri
2  header = read the token's header
3  key = first key whose kid equals header kid
4  if no key: reject
5  verify signature with key, using header alg
6  accept user
```

**Line 1.** Taking the keys from the `jwks_uri` listed in the discovery document is correct. Fetching them only once is not, as the note on line 4 explains.

**Between lines 2 and 3.** A check is missing. The header's `alg`, which names the signing algorithm, has to equal the **ID token signing algorithm** shown on the app's **Settings** tab in the Claude Console. Any other value must be rejected. The one exception is an algorithm switch, during which both ES256 and RS256 should pass.

**Line 3.** Matching on `kid`, the header field that names the signing key, is half of the rule. Select the key whose `kid` and `alg` both agree with the header.

**Line 4.** This rejects too early. Anthropic's signing keys rotate, so an unmatched token may have been signed by a key that the startup copy lacks. Fetch the keys again, retry the match, and reject only if nothing matches the second time.

**Line 5.** Use a cryptography library for the project's language here.

**Line 6.** A passing signature is not the last step. Check the ID token's claims next.